Code that logs Claude API failures has to look at two levels of the response body. The error category and its description sit inside the nested `error` object, as `type` and `message`. The identifier of the request sits at the top level as `request_id`, next to a `type` whose value is just `"error"`.

```json
{"type": "error", "error": {"type": "invalid_request_error", "message": "max_tokens: Field required"}, "request_id": "req_011CSHoEeqs5C35K2UUqR7Fy"}
```

Here the category `invalid_request_error` comes from the inner `type`, not the outer one.